The `fallbacks` field is what enables server-side fallback, the Claude API beta that retries a refused request on another model. Its only trigger is a refusal from a safety classifier. Sending a beta header such as `server-side-fallback-2026-07-01` without the field changes nothing, and that request never falls back. The field's scope is the single request that contains it. If one of your tools makes its own model call, that call doesn't inherit `fallbacks`.